The SEP process is the route by which a solution from the Model Context Protocol (MCP) Transports Working Group reaches the Core Maintainers. The solution is presented to them as an SEP, and this happens after the working group has reached consensus under its decision-making process. It is the last of four workflow steps, following the problem statement, the definition of a solution, and review with iteration.